`MessageCreateParams.builder()` assembles a raw-schema structured outputs request in the Claude Java SDK. Structured outputs make Claude's response follow a JSON schema. The builder's `.outputConfig(...)` receives an `OutputConfig`, whose `.format(...)` is a `JsonOutputFormat` holding the schema. Both of those classes live in `com.anthropic.models.messages`.

```java
AnthropicClient client = AnthropicOkHttpClient.fromEnv();

OutputConfig outputConfig = OutputConfig.builder()
    .format(JsonOutputFormat.builder().schema(schema).build())
    .build();

MessageCreateParams createParams = MessageCreateParams.builder()
    .model(Model.CLAUDE_OPUS_5_6)
    .maxTokens(1024)
    .outputConfig(outputConfig)
    .addUserMessage("Extract the sender's name and email.")
    .build();
```

The `schema` variable is a `JsonOutputFormat.Schema` built beforehand.